**My counts don't add up: 40 vaults created in Claude Managed Agents, zero deleted, yet paging through the whole list yields 33. Bug?**

Probably not a bug. Check whether the missing seven were archived. List calls for vaults (per-user credential collections, currently in beta) leave archived records out by default, and lists of the credentials within a vault behave the same way. Repeat the request with `include_archived=true` and the archived entries join the results. A vault record carries an `archived_at` field, which is `null` on a freshly created vault, so look at that field when sorting out which entries are which.